**Three Bash Executables Compared for the Ralph Loop Stop Hook on Windows**

The Ralph Loop plugin for Claude Code keeps Claude iterating on a task by means of a Stop hook, a bash script that blocks normal session exit and returns the same prompt. The plugin's README mentions three kinds of bash on Windows and recommends only one of them for this hook.

| Bash | Description in the README | Standing |
|---|---|---|
| WSL bash | Often misconfigured | The plain `bash` command may resolve to it instead of Git Bash, which causes the hook to fail |
| `Git/usr/bin/bash.exe` | Raw MinGW bash without utilities in PATH | Not to be used |
| `Git/bin/bash.exe` | Wrapper with the proper PATH | The one to use |

WSL bash is the unintended choice. A user whose Stop hook ends up running under it may see a message such as `execvpe(/bin/bash) failed: No such file or directory`, or one such as `wsl: Unknown key 'automount.crossDistro'`.

The other two executables both sit under the `Git` folder, and their paths differ only by the `usr` segment. What separates them is PATH: the wrapper at `Git/bin/bash.exe` has the proper one, and the raw MinGW bash at `Git/usr/bin/bash.exe` lacks utilities in it.

The choice is recorded in the cached plugin's hook configuration, which the user edits to name Git Bash explicitly. According to the README, that file is at `~/.claude/plugins/cache/claude-plugins-official/ralph-wiggum/<hash>/hooks/hooks.json`, under a folder called `ralph-wiggum`.